**User-profile messages on Claude Platform on AWS**

*I heard certain admin keys can fetch flagged messages sent with a user profile. We run on Claude Platform on AWS. Which key do we need?*

That option belongs to Claude Platform, where some Enterprise Admin API keys have it in some organizations. On Claude Platform on AWS and on Claude Models on Google Cloud (Anthropic managed), the Safety Cases API, which is in beta, can't read a message that you sent with a user profile. If the workspace has a Case bucket, use the message's Transcript file in that bucket.

A second limit applies to every read on these two platforms: a message is readable only if one of your organization's Safety Cases lists it.